**The diagnostic report and scheduled tasks**

The diagnostic report in Claude Desktop on third-party (3P) has a section named **Scheduled tasks**. It's meant for a support request about scheduled tasks, which are prompts that a user saves with a schedule on the **Scheduled** page in the Claude tab or the Code tab and that the app runs in a new session at each scheduled time.